A department head at a middle school is writing a short guide for her math team. One teacher asks whether a quiz review sheet sent over from Claude is kept under different rules than one he saves himself inside MagicSchool.

The rules are the same. Content imported through the MagicSchool Connector, listed on the Claude marketplace as MagicSchool AI, is stored in the user's MagicSchool Resource Library under MagicSchool's normal retention and privacy policies. The listing puts it as "the same as if you saved the content manually in MagicSchool." The department head can tell her team that a review sheet saved through the connector is handled like any item they save by hand. She can add that the organization controls whether the connector is available to them.